An application built on Claude Managed Agents, Anthropic's managed agent harness that launched in beta, may want to follow lifecycle events of its sessions or of its credential vaults. Both kinds of event are among the types that it can subscribe to. The mechanism for that subscription is webhooks, which Claude Managed Agents began supporting on May 6, 2026.